# Decision Guide: Which Object to Call in the Zoom Video SDK for Web

The Zoom Video SDK for Web arranges its objects in levels 0 to 3, and a developer navigates to an object instead of constructing it. The singleton hierarchy guide in the Zoom plugin (Anthropic's knowledge-work-plugins repository) matches each kind of task to a level.

**Is the SDK not yet initialized?** Use Level 0, the `ZoomVideo` module, to check compatibility with `ZoomVideo.checkSystemRequirements()`.

**Does the task concern the session itself?** Use Level 1, the `VideoClient`, written here as `client`. It joins with `client.join(...)` and supplies feature clients such as `client.getChatClient()`. It also lists participants with `client.getAllUser()` and identifies the current user with `client.getCurrentUserInfo()`. To leave, call `client.leave()`, and to end the session, call `client.leave(true)`.

**Is it a media operation?** Use the Level 2 Stream from `client.getMediaStream()`. The camera starts with `startVideo()`, stops with `stopVideo()` and changes with `switchCamera(deviceId)`. For a given user's video, the calls are `attachVideo(userId, quality)` and `detachVideo(userId)`.

**Is it chat, recording, transcription or a command?** Use a Level 2 feature client, an object dedicated to one feature:

```javascript
client.getChatClient().send(message);
client.getRecordingClient().startCloudRecording();
client.getLiveTranscriptionClient().startLiveTranscription();
client.getCommandClient().send(text);
```

**Are details about a person needed?** Use Level 3, the Participant object, and read properties such as `user.bVideoOn` or `user.displayName`.